**The ZDR status isn't "active". Can I route the customer to ZDR while I look for the reason?**

*Question:* Our customer applied to Anthropic for zero data retention and says it's nearly done. Their Claude API user profile doesn't show `active`. Is there a reason field, and may I switch them early?

*Answer:* No on both counts. If the data retention exemption status (`programs.efs.features.data_retention_exemption.status`) holds any value other than `active`, or is missing, that end customer's requests must remain in your workspace with 30-day retention. They move to the workspace with zero data retention (ZDR) only once the status is `active`. The response doesn't explain the status, so start by asking the end customer whether their application is in review, declined, or still approved.